# Workspace encryption keys in Terraform: a permanent attachment

A Claude Platform workspace can be given an encryption key. In the Anthropic Terraform provider, the key is represented by the `anthropic_external_key` resource and the workspace by `anthropic_workspace`.

The attachment is permanent. After a key is attached, the workspace can neither drop it nor swap it for another. The key resource is constrained too: as soon as any workspace uses an `anthropic_external_key`, its `provider_config` can no longer be changed. The route to a different key is to create a new workspace with that key.

One step precedes attachment everywhere, which is granting Anthropic access to the key. The procedure after that is decided by the platform that the Terraform provider block uses. Where the key is stored does not select the procedure.

With a provider block that uses the **Claude API**, the work is staged. The `anthropic_external_key` resource is applied on its own, the key is validated, and only then is `external_key_id` set on the `anthropic_workspace`.

With **Claude Platform on AWS**, you declare the `anthropic_external_key` resource and set `external_key_id` on an `anthropic_workspace`. The act of attaching checks the key.

With **Claude Models on Google Cloud (Anthropic managed)**, Terraform does the first part: it applies the `anthropic_external_key` resource. Verifying the key and attaching it both happen afterward in the Claude Console.

Consider an engineer whose provider block uses the Claude API. Whichever service holds the key, the Claude API sequence applies: grant access, apply the key resource alone, validate, then set `external_key_id`.